**A failure that surfaces only during variant generation**

Some CAD models fail only once design variant generation has started, because their tree looked parametric and the model was not. Holes may stay where a sketch constraint put them, whatever value "hole_spacing" holds, and two fillet features sharing a name may differ in that one radius is parametric and the other hard-coded. In Anthropic's Claude for Manufacturing plugin, the design-space-explore skill warns about this in its parametric check: a dimension can resemble a parameter and still not be "driving" any geometry.